A marketing-automation tool lets one agency hold many accounts. The developer needs each agent's access token tied to the right account, and must stop one agency from naming another agency's account.

With workload authorization grants for Claude Managed Agents (short-lived JWTs identifying an agent; beta, available by request), the tool gives each account an identifier such as `acme-prod`, which the customer sets as `aud_tenant`. An authorization server that uses `aud_tenant` follows three rules:

1. A grant with no `aud_tenant` is rejected.
2. The account it names must belong to the customer identified by `iss`, the customer's issuer URL.
3. The token is issued for that account.

The second rule blocks the cross-agency case: an agent from a different organization presenting `acme-prod` fails, because its `iss` points to a customer that does not own the account.